**Q: I can hand `req.headers` straight to the Anthropic SDK's webhook `unwrap()` call, right? It's the headers object from the incoming request.**

No, not when `req.headers` is a fetch `Headers` object. The call `client.beta.webhooks.unwrap(body, {headers})` wants the headers as a plain `Record<string, string>`, meaning an ordinary object that maps header names to string values. The setup guide for the Slack × Claude Managed Agents bridge in Anthropic's claude-quickstarts repository lists this as a gotcha and says to convert the headers first with `Object.fromEntries(req.headers)`:

```ts
const headers = Object.fromEntries(req.headers);
client.beta.webhooks.unwrap(body, {headers});
```

The converted object is the plain header map that `unwrap()` expects.